"All models", paired with the status "Available", is the whole support statement for prompting Claude directly. A developer deciding between `claude-haiku-4-5-20251001` and `claude-opus-5-5`, for example, has no shortlist of compatible models to consult, since no subset is singled out. The one-row statement applies across seven platforms, from the Claude API to Microsoft Foundry, and the feature that it describes is the Messages API.